Both `allow_mcp_servers` and `allow_package_managers` start as `false` in a Claude Managed Agents (beta) cloud environment with `limited` networking, and each has a case where leaving it off produces a 400 error. With `allow_mcp_servers` off, creating a session fails when the agent, or an agent it can delegate to, declares an MCP server on a host missing from `allowed_hosts`. With `allow_package_managers` off, the API rejects an environment that specifies `packages`, the field for preinstalled packages. Listing the registry hosts in `allowed_hosts` does not prevent that second rejection.